# Policy hooks in the claude-quickstarts OpenShell demo

Anthropic's OpenShell demo in anthropics/claude-quickstarts confines each Claude Managed Agents session to a sandbox, and it applies one `policy.yaml` to all of them. A policy hook is a program of your own that decides each session's policy instead. You name it in `ON_WORK_HOOK` before running `./start.sh`. The host script `on-work.sh` then calls it at four points, with the poller's IDs in its environment and the environment key already removed.

| Call | Moment | Effect of the answer |
|---|---|---|
| `admit` | Before anything is created, with the session token on stdin | Non-zero refuses the session. Printed `key=value` lines become extra sandbox labels, passed to later calls in `ON_WORK_LABELS`. |
| `policy <file>` | When a new sandbox is needed, in place of filling in `policy.yaml` | The hook writes the policy to `<file>`. Non-zero means no sandbox is created. |
| `verify <file>` | Before restarting a stopped sandbox or reusing a running one, and right after creating one | 0 uses it. 1 deletes it, `/workspace` included, and makes a new one. Anything else refuses the session. |
| `start` | Just before the worker starts | Non-zero refuses the session. |

For `verify`, `<file>` holds the policy that the gateway, OpenShell's local service that creates sandboxes, reports for that sandbox. A newly created sandbox that gets the answer 1 is not replaced; the session is refused.

While the hook decides, `on-work.sh` holds a `flock` lock per session under `ON_WORK_LOCK_DIR`. The lock stops a redelivered work item from replacing a sandbox in which another run is starting a worker.

Three further variables accompany a hook: `SANDBOX_BASE_URL`, the API as the sandbox reaches it (default `ANTHROPIC_BASE_URL`), `SANDBOX_MAX_IDLE` (default `60s`) and `SANDBOX_APP_LABEL` (default `shs-openshell`).